An engineering lead at a logistics company is planning a large migration and wonders whether several AI agents could collaborate on it, the way his human staff do, instead of one agent working alone.

Claude Code, Anthropic's terminal-based agentic coding tool, added a feature for this in version 2.1.32. It is called agent teams, and its purpose is multi-agent collaboration. Using it requires this setting:

```
CLAUDE_CODE_EXPERIMENTAL_AGENT_TEAMS=1
```

Two cautions apply before he turns it on. First, agent teams arrived in 2.1.32 as a research preview. Second, Anthropic's changelog labels the feature token-intensive, meaning that it consumes many tokens, the units of text that a model reads and writes. He should take that heavy token use into account when deciding whether the migration is a good fit for agent teams.